**Can I pin marketplace validation to a specific commit? A short hash like `9fceb02` would be handy. What happens with no ref at all?**

You can pin a commit, but it takes the full 40-character SHA. In the Plugins API for Claude Enterprise, `validate_repository` accepts a JSON body with two fields. `repository_url` is required and must be the `https://` URL of a public repository on github.com. `ref` is optional and holds either a branch name or a full commit SHA. In the Python SDK:

```python
import anthropic

client = anthropic.Anthropic()

report = client.organization.plugin_marketplaces.validate_repository(
    repository_url="https://github.com/example-org/claude-plugins",
    ref="9fceb02d0ae598e95dc970b74767f19372d61af8",
)
print(report.valid)
```

A branch works the same way, for example `ref="release-candidate"`. Leave `ref` out or send `null`, and validation uses the branch a synchronization would read, which is usually the repository's default branch.